A sales director named Yuki hears that a rival offered one of her account executives a higher salary, and she is ready to match the number straight away. The two packages may differ in more than salary. A tip in the `/comp-analysis` skill of Anthropic's HR plugin addresses this: "Total comp, not just base".

The skill advises including equity, bonus and benefits for a complete picture. In its framework, base salary is only the cash component. Equity means RSUs (restricted stock units), stock options or other equity, bonus means annual target and signing bonuses, and benefits means health, retirement and perks. When Yuki runs `/comp-analysis`, she would supply all of these for both packages. The skill's benchmark table reports total compensation in its own column beside base and equity.